**My `kubectl delete pod` on a self-hosted Claude Managed Agents sandbox printed `deleted` and now it just sits there. Will Ctrl+C undo the delete?**

It won't. Interrupting with Ctrl+C leaves the delete in effect, so go ahead and press it. Then pick up the procedure for a `Terminating` pod at the step that ends the pod's processes. The pod's name is `${POD:-$SANDBOX}`, where `SANDBOX` and `POD` are the shell variables holding the sandbox and pod names you looked up for the delete:

```bash
kubectl -n cma exec "${POD:-$SANDBOX}" -c worker -- \
  /bin/sh -c 'kill -KILL -1'
```

From there, finish that procedure: list the pods to check that this one has left `Terminating`, force-stop the session's work item, decide whether the node must be powered off, and revoke and replace credentials.